**Bootstrap settings not applying on one laptop. How do I check whether it's stuck on user approval?**

Read the Claude Desktop log on that machine. When a response from your bootstrap server (the endpoint that returns each user's configuration) contains values that need user consent, the desktop log names the keys awaiting consent. It also records the decision the user made in the **Apply settings from your organization?** dialog.

Those log entries are worth checking first because a pending approval holds back the entire response. Until the user clicks **Allow**, none of that response takes effect, so settings unrelated to the pending keys will look missing too. If the user quit or closed the dialog, the app asks again the next time it opens.